When a coding agent in Claude Managed Agents (beta) should start writing tests, its system prompt has to say so. The same agent ID is kept, and the edit yields a fresh version whose number appears on the returned agent. From the Anthropic Go SDK, the edit is a call to `client.Beta.Agents.Update`, with the number read from `updatedAgent.Version` once the error has been checked.

```go
updatedAgent, err := client.Beta.Agents.Update(ctx, agent.ID, anthropic.BetaAgentUpdateParams{Version: anthropic.Int(agent.Version), System: anthropic.String("You are a helpful coding agent. Always write tests.")})
if err != nil {
    panic(err)
}
fmt.Println(updatedAgent.Version)
```